Yusuf maintains a small script that alerts his team whenever the settings of their Anthropic trace export change, based on a last-modified time. Some edits trigger it and others don't, and he wants to know the rule.

In Anthropic's Terraform provider, the `updated_at` attribute of the `anthropic_telemetry_destination` data source is the time of the last change to the destination's configuration or state. The details:

- Changes to `delivery_health`, the most recent delivery results, don't change it.
- An update that sets a header value always changes it, even when the value is the same as before.
- An update that changes the destination's workspace list changes it.
- Adding or removing a single workspace on the list doesn't change it.

His script will therefore fire when a header is set to an identical value and will miss single-workspace additions and removals.